A dentist who runs her own practice is cautious about new software. Before trying an AI assistant on her books, she asks how many other businesses have used it and whether they came back after the first try.

Anthropic gave both numbers for QuickBooks in Claude, its offering built in partnership with Intuit. On December 8, 2026, Anthropic reported that more than 85,000 businesses had used QuickBooks in Claude through organic discovery alone, and that 80% of them were repeat users. The first number speaks to how many businesses tried it, and the second to how many of those used it again. Anthropic added that many were using it to manage their business finances. These are Anthropic's own figures as of that date, and the dentist should read them that way.